The `examples/run1-toml` folder in Anthropic's GitHub repository anthropics/code-migration-kit-with-claude-code holds run artifacts. They were preserved from the first dogfood run of the Claude Code Migration Kit, a starter kit of prompts, templates and scripts for large-scale language migrations with Claude Code. "Dogfood" here means that the kit was tried on a real migration. The folder's README is titled "run1-toml: preserved run artifacts" and states that its contents are not runnable demos.